A budget meeting at a podcast hosting company comes down to one choice: train a conventional classifier for support email, or call a large language model (LLM). The developer wants criteria rather than opinions.

Anthropic names seven indicators that an LLM such as Claude fits a classification task better than traditional machine learning (ML):

1. Labeled training data is limited.
2. The categories are likely to change or evolve over time.
3. Inputs are complex, unstructured text.
4. The classification rules are based on semantic understanding.
5. Classification decisions need explanations.
6. Edge cases and ambiguous tickets should be handled more effectively.
7. Multilingual support is needed without maintaining separate models.

The developer checks the podcast inbox against each one. It has few tagged emails, long free-form complaints about audio uploads, and creators writing in several languages, all of which point toward ticket routing with the Claude API.